`messages.stream`, Claude's streaming call in the Anthropic Python SDK, fits a voice assistant better than the non-streaming `messages.create` because its first tokens arrive much sooner, which lowers the latency that a user perceives. The Claude Cookbook notebook "Low latency voice assistant with ElevenLabs" timed both with `claude-haiku-5-5` at low effort on the prompt "Hello, Claude." In its sample run, the full non-streamed reply took 1.03 seconds, while the first streamed token came after 0.71 seconds, about 31% less.